Before taking a new divorce client, Ruth, a family lawyer in solo practice, thinks back over past matters and scans her list of clients to see whether she has ever represented the other spouse. She has no formal system and wonders whether she should invent one to answer the setup questions in Anthropic's litigation-legal plugin, part of claude-for-legal.

She doesn't need to. The plugin's `/cold-start-interview` skill, which interviews the user and writes a practice profile, asks solos how they run conflicts clearance, meaning the check for conflicts of interest before taking a matter. The skill notes that a solo's version is usually informal, memory plus a client list check, and says this is fine. It tells Claude to capture the process as it is, so Ruth's description of memory and her client list goes into the profile unchanged.